# How to route an incoming request from Claude at your authorization endpoint

This procedure is for a connector's authorization server that supports signing in with Claude (beta). "Claude's request" is the authorization request in which Claude asks for access to a person's account with your product. It carries `idp_hint=claude` when the person picked **Continue with Claude** while adding your connector.

1. **Validate.** Apply the checks you apply to every authorization request.
2. **Save.** Generate a new random value. Under it, store the request and the current time in the browser session.
3. **Carry the value.** Pass it through your pages so that two open tabs stay separate.
4. **Branch.** Take the first case that applies:
   - The person is already logged in to your product: go to your permission screen, the page where they allow a client to access their account. Treating them as logged out is also permitted.
   - The request includes `idp_hint=claude`: send your sign-in request to `auth.claude.com` at once, or first display your optional Continue with Claude page.
   - Neither applies: show your login page. A click on its Claude button leads to your sign-in request, and any other login method leads to the permission screen.
5. **Honor the hint once.** Each saved request gets one action on `idp_hint=claude`, which keeps the person out of a redirect loop.

When you do send the sign-in request, the random value from step 2 becomes its `state`. Store your `nonce` and code verifier under the same value, use the redirect URI that points to your authorization server, and take no value from Claude's request.